# Decision guide: CLAUDE.md, an output style, or `append`?

Three ways of customizing a Claude Agent SDK agent suit three different needs.

**The instructions describe the project: use CLAUDE.md.** This file of project context persists across every session in the project, reaches teammates through git, and is discovered automatically, so no code changes are needed. One condition can switch it off: it is not loaded when `settingSources` is an empty array.

**The instructions define a reusable role, tone, or format: use an output style.** In Claude Code and the Agent SDK, an output style is a saved instruction set kept as a markdown file, with frontmatter metadata (`name`, `description`) above the prompt content. The same file serves many sessions and projects. A second decision follows, because a custom style omits Claude Code's software engineering instructions by default:

- If the agent still does software engineering, set `keep-coding-instructions: true` in the frontmatter. A code-review persona is the typical case, since it gains from Claude Code's security and code-quality guidance. The flag works only in sessions on the full system prompt.
- If the style replaces the role entirely, leave the coding instructions out.

**The instructions add rules to Claude Code's normal behavior: use `append`.** The `claude_code` preset is the CLI's system prompt, and its `append` property adds your text while preserving all built-in functionality.

TypeScript:

```typescript
systemPrompt: {
  type: "preset",
  preset: "claude_code",
  append: "Always include detailed docstrings and type hints in Python code."
}
```

Python, inside `ClaudeAgentOptions`:

```python
system_prompt={
    "type": "preset",
    "preset": "claude_code",
    "append": "Always include detailed docstrings and type hints in Python code.",
}
```